Food truck owners type in their dishes, and a menu-page tool sends them to Claude Opus 4.5 through the Claude API. The developer keeps a growing list of one-off style notes, yet a taco truck and a crêpe stand still get near-identical pages.

Anthropic provides a ready-made system prompt snippet for distinctive, creative front ends. Wrapped in `<frontend_aesthetics>` tags, it tells Claude that it tends to converge toward generic, "on distribution" outputs, then points it at four areas: typography, color and theme, motion, and backgrounds. The developer can put the whole snippet in the system prompt:

```text
<frontend_aesthetics>
You tend to converge toward generic, "on distribution" outputs. In frontend design, this
creates what users call the "AI slop" aesthetic. Avoid this: make creative, distinctive
frontends that surprise and delight.

Focus on:
- Typography: Choose fonts that are beautiful, unique, and interesting. Avoid generic
fonts like Arial and Inter; opt instead for distinctive choices that elevate the
frontend's aesthetics.
- Color & Theme: Commit to a cohesive aesthetic. Use CSS variables for consistency.
Dominant colors with sharp accents outperform timid, evenly-distributed palettes. Draw
from IDE themes and cultural aesthetics for inspiration.
- Motion: Use animations for effects and micro-interactions. Prioritize CSS-only
solutions for HTML. Use Motion library for React when available. Focus on high-impact
moments: one well-orchestrated page load with staggered reveals (animation-delay)
creates more delight than scattered micro-interactions.
- Backgrounds: Create atmosphere and depth rather than defaulting to solid colors. Layer
CSS gradients, use geometric patterns, or add contextual effects that match the overall
aesthetic.

Avoid generic AI-generated aesthetics:
- Overused font families (Inter, Roboto, Arial, system fonts)
- Clichéd color schemes (particularly purple gradients on white backgrounds)
- Predictable layouts and component patterns
- Cookie-cutter design that lacks context-specific character

Interpret creatively and make unexpected choices that feel genuinely designed for the
context. Vary between light and dark themes, different fonts, different aesthetics. You
still tend to converge on common choices (Space Grotesk, for example) across
generations. Avoid this: it is critical that you think outside the box!
</frontend_aesthetics>
```